Midway through a long Claude Code conversation about a data pipeline, Wei wants his branch checked for bugs. His worry is that reading all those changed files will crowd the conversation he has built up. To avoid that, he has been opening a second terminal window and waiting for it to finish.

He can type `/code-review` in the session he already has. In a terminal session, the review runs as a background subagent, a separate worker with its own context window, so its reading doesn't fill his conversation. Wei can keep working on the pipeline in the meantime.

When the review completes, the findings arrive in his conversation. At that point he asks Claude to fix what the review found.